`GET /v1/files/$FILE_ID/content` downloads a file from a Claude Managed Agents session (beta), and cURL's `-o downloaded_file.txt` saves it locally. The documented download request sends just `x-api-key` and `anthropic-version: 2026-10-21`. Listing a session's files with the `scope_id` query parameter differs on this point, since that call also sends `anthropic-beta: managed-agents-2026-04-01`.

```bash
curl "https://api.anthropic.com/v1/files/$FILE_ID/content" \
  -H "x-api-key: $ANTHROPIC_API_KEY" \
  -H "anthropic-version: 2026-10-21" \
  -o downloaded_file.txt
```